`evaluate_db_advanced` is the Python function that evaluates hybrid search (contextual embeddings plus Elasticsearch BM25) in the Claude Cookbook guide "Enhancing RAG with contextual retrieval", published September 13, 2024. Before measuring anything, it runs the first 10 evaluation queries through `retrieve_advanced` as warm-up and throws the results away. It then computes Pass@k, which checks whether the correct ("golden") chunks appear in the top k results, for each k value. The default k values are `[5, 10, 20]`.

```python
warm_up_queries = original_data[:10]
for query_item in warm_up_queries:
    _ = retrieve_advanced(query_item["query"], db, es_bm25, k_values[0])
```